**Q: Two of us wrote end-of-stream handling for async Claude calls in Java. Mine checks `error.isPresent()` and hers checks `error != null`. Which of us is wrong?**

Neither, provided each check sits in the right place. The Anthropic Java SDK has two ways to report that an async stream finished or failed. In an `AsyncStreamResponse.Handler`, the method `onComplete(Optional<Throwable> error)` receives an `Optional`, so `error.isPresent()` is the test. With `onCompleteFuture()`, called after `subscribe()`, the `whenComplete` callback tests `error != null`:

```java
client.async().messages().createStreaming(params)
    .subscribe(chunk -> {
        IO.println(chunk);
    })
    .onCompleteFuture()
    .whenComplete((unused, error) -> {
        if (error != null) {
            IO.println("Something went wrong!");
        } else {
            IO.println("No more chunks!");
        }
    });
```

In this code, `client` is an `AnthropicClient` and `params` is the request's `MessageCreateParams`.